`/claude-security:threat-model`, the Claude Security plugin command that drafts a threat model in Claude Code, asks whether Claude may read your connectors. Allowing it has two consequences. Claude's search terms leave your machine, and those terms can include words from your scan report. Claude can also be misled by what it reads in the connectors, and the same risk applies to text that you paste.